The class `BetaInputTokensTrigger` is built on its own in the Anthropic Java SDK and only afterward handed to the builder of an edit, the strategy object used by context editing on the Claude API's beta endpoint. The edit builder has no `.inputTokensTrigger(N)` shortcut. Running `javap` on the edit class, such as `BetaClearToolUses20250919Edit`, and on the trigger class lists the exact setter names.

```java
// Not available on the edit builder:
// .inputTokensTrigger(N)
```